**Why a button on a connector's interactive page fails**

A button on one of the interactive pages that a Claude for Government connector displays in Claude Desktop fails when it depends on a listed tool, unless that tool carries the **Widget tool** badge and is on. The administrator can fix this by deleting the tool's row from **Tool policy**, which leaves the tool unlisted and also discards the rule that was set for it. Unlisted tools, like switched-on badged tools, are usable by these pages with no prompt to the member. Such pages are called widgets.